**I've always figured a careful written description of the style is just as clear to Claude as examples are. Does the skill-creator guidance agree?**

It does not. The output-patterns.md reference of the skill-creator skill in Anthropic's anthropics/financial-services repository says: "Examples help Claude understand the desired style and level of detail more clearly than descriptions alone." The statement closes its account of the Examples Pattern, which recommends input/output pairs for skills whose output quality depends on seeing examples. The comparison is with descriptions used alone, and the reference's own sample combines the two. It shows two commit messages as examples and then adds a one-line description of the style: type(scope): brief description, then detailed explanation.